A footwear brand has a wholesale arm and a retail arm, and both will use a vendor's Claude-based product-copy tool. The developer handling the integration has made a tracker with one application row per arm, plus a question mark: the company has never had its own Claude account.

The tracker needs a single row. When a company applies through its vendor's link to the Verification Portal, Anthropic's site for program applications, it applies once for the whole company, however many Claude organizations it has. The question mark is resolved after opening the link: a company without a Claude organization creates one there and selects **Company or organization**. An individual account can't apply, and the sign-in must be a work email address on the company's domain. The developer then clicks **Link profile** and opens **Enterprise Frontier Safeguards**, which is in beta.